# Decision Guide: Resolving Doubts When Using the Zoom Plugin's Video SDK Flutter Skill

The Zoom plugin, a partner-built Claude plugin kept in Anthropic's knowledge-work-plugins repository, helps plan, build and debug Zoom integrations. The troubleshooting notes of its Video SDK Flutter skill pair several recorded problems with an action. This guide arranges them by the situation a developer faces.

**Are you about to roll out a build based on a package archive?**
Verify the actual package version fields first. The notes advise handling the archive's filename and the package metadata independently, since the two were found to disagree in the local Flutter archive that was examined. A name on a file therefore does not settle which version the package declares.

**Is a specific symbol missing from the crawled Flutter reference?**
Recrawl the missing pages in a targeted way. The skill's reference was collected by a crawl, an automated fetch of web pages, from `sdk/custom/flutter/index.html`, an address discovered through links in the docs. That crawl completed, but with one page-level error among a very large set, so an absent symbol may reflect a gap in the collected pages.

**Does a Zoom doc's setup pattern or package version look out of step with your wrapper?**
The notes warn that some docs may lag current wrappers on both points. They recommend pinning versions that have been tested and maintaining an internal compatibility matrix, a team's own table of versions known to work together.

**Are you relying on a helper, enum or error from the API reference?**
These are the areas that the notes single out in calling the reference very large and highly version-sensitive. The same advice on pinning and the compatibility matrix applies.